**What is the ActVox plugin in the Claude marketplace for?**

ActVox is a plugin listed in the Claude marketplace that lets you read and update a shared ActVox workspace from Claude. According to its listing, it covers five kinds of content in that workspace: pages, tables, comments, files and assigned tasks. Claude acts there with the permissions you grant when you sign in, so the sign-in step sets what it may read or change. The listing is at https://claude.com/marketplace/plugins/actvox and has an "Add to Claude" link. Among the included items are a connector to api.actvox.com, skills such as actvox-document and slash commands such as /actvox-status.